Grace, a teacher trying out a weather tool that a friend built, opens Claude for Desktop and sees no sign anywhere in the window that extra tools can be attached. She wonders whether her copy lacks the ability.

Claude for Desktop shows its Model Context Protocol (MCP) interface elements only when at least one MCP server, a program that supplies tools, is properly configured. Grace first makes sure that the app is updated to the latest version. She then opens `claude_desktop_config.json`, the app's configuration file, and adds the server under the `mcpServers` key:

```json
{
  "mcpServers": {
    "weather": {
      "command": "node",
      "args": ["/ABSOLUTE/PATH/TO/PARENT/FOLDER/weather/build/index.js"]
    }
  }
}
```

The placeholder is replaced with the real absolute path to the server on her machine. Saving is not the final step: she also has to restart Claude for Desktop.